Provisioning for a team can be set up with either JIT or SCIM, and a single Claude Help Center article addresses both options. Points to weigh before enabling them appear in a different article on important considerations for single sign-on (SSO) and provisioning. The setup guidance itself is found in the identity management collection under the title "Set up JIT or SCIM provisioning".